Five slash commands cover the support tasks of triaging a ticket, researching a question, drafting a reply, escalating an issue and writing a knowledge base article. In that order they are `/triage`, `/research`, `/draft-response`, `/escalate` and `/kb-article`. All of them belong to Anthropic's Customer Support plugin, whose README says that it "turns Claude into a customer support co-pilot."